**One more read to reach the build note**

After a create request failed, a podcast network's developer found that a show-notes plugin with the intended name already exists. Several jobs share the API key, so the creator ID settles nothing, and she wants to match the unique note that her build sent.

In the Plugins API on Claude Platform, the `release_notes` value to compare is on a version. When the thing being checked is a plugin, follow its `latest_version_id` field:

1. Get the plugin and take its `latest_version_id`.
2. Read the version that this ID names.
3. Compare that version's `release_notes` with what the build uploaded.

The comparison is useful only if each build has its own value. If `release_notes` is `null`, or she cannot tell for another reason, she treats the plugin as not hers.